**Q: We're about to give Claude to staff in our field offices, some of them quite remote. What did Prosper Global find that field teams need?**

Prosper Global, a humanitarian organization working in 35+ countries, identified four needs when bringing field teams onto Claude in new contexts. Teams need persistent context, so that they are not rebuilding background information every session. They need version-aware accuracy on technical systems. Remote districts need a low-bandwidth option. Training should be short and practical rather than delivered in long sessions. Nayid Orozco, Prosper Global's AI Solutions and Delivery Manager, called these critical lessons in an interview with Anthropic.